A user message such as "What's the weather like in Paris? Also, what's 15 + 27?" touches two separate capabilities, yet it doesn't need two runners. In the Anthropic Python SDK, define `get_weather` and `calculate_sum` with `@beta_tool`, then list them together as `tools=[get_weather, calculate_sum]` in one call to `client.beta.messages.tool_runner(...)`. That method creates the tool runner, a beta helper that runs whichever listed tool Claude calls.